The Fiscal Quarter Rule of `earnings-preview-single`, an earnings preview skill in the S&P Global plugin, says where the quarter label comes from. The fiscal quarter and year are taken exactly as stated in the earnings call name returned by `get_next_earnings_from_identifiers` or `get_earnings_from_identifiers`. That wording is used verbatim in the report title, headers, tables and all references. If the call name is ambiguous, the rule says to cross-reference the period labels from `get_financial_line_item_from_identifiers`.